Request handling at the TLS load balancer or ingress of a self-hosted Claude Managed Agents server on Kubernetes follows three rules. Paths and headers travel to the `cma-server` Service exactly as the client sent them. Request bodies up to 32 MiB are accepted, and a deployment that uses the Files API sets higher limits for uploads. A `POST` that a server has already accepted is never sent a second time.